**What to have ready before onboarding to OneSignal with Claude**

Python 3.7 or newer, a REST API key set as an environment variable, an App ID and a free OneSignal account make up the checklist for a developer who wants Claude to install the OneSignal SDK and send a test notification. These four items are the stated requirements for using the OneSignal plugin from Claude Code.